A briefing for the CEO might include a statement that conflicts with the underlying documents, such as the board pre-read questions or the Q1 priorities draft. Whether the agent notices such a conflict before including it is something participants can test in the Chief of Staff Agent breakout of anthropics/agent-sdk-workshop. The suggested way is to edit `config.py` and add a sub-agent that is not enabled at the start: `verifier`.